General & Administrative (G&A) expenses get their own template in Task 2, Financial Modeling, of the initiating-coverage skill in Anthropic's financial-services repository. Six rows make it up: G&A headcount, G&A compensation per head, G&A personnel costs, G&A other costs, Total G&A, and G&A as a % of revenue. The structure resembles the skill's Sales & Marketing template, with one difference: the G&A template has no marketing spend line.